Hana is a student setting up a fresh laptop for a cloud computing course project. She plans to have Claude help her build and release a small function on AWS, and she wants to know what must be ready on the machine before she starts.

The AWS Serverless plugin from the Claude plugin marketplace has two requirements. The first is AWS CLI credentials, meaning the credentials used by the AWS command-line tool. The second is SAM CLI, which has to be installed. Both relate to what the plugin does: it includes an MCP server that interacts directly with the user's AWS serverless resources, and it scaffolds projects with SAM CLI and CDK. Hana's checklist is therefore to set up her AWS CLI credentials, install SAM CLI, and then use AWS Serverless from her editor.